Before putting an agent on a recurring timetable, confirm that its model ID is one of the following: `claude-haiku-5-5`, `claude-haiku-4-5-20251001`, `claude-sonnet-5-6`, `claude-sonnet-5-5`, `claude-sonnet-5`, `claude-sonnet-4-6`, `claude-opus-5-6`, `claude-opus-5-5`, `claude-opus-5`, `claude-opus-4-8`, `claude-opus-4-7`, `claude-opus-4-6`, `claude-opus-4-5-20251101`, `claude-mythos-5-2`, `claude-mythos-5-1`, `claude-mythos-5`, `claude-mythos-preview`, `claude-fable-5-2`, `claude-fable-5-1` or `claude-fable-5`. These twenty are the models supported by scheduled deployments, the beta capability of Claude Managed Agents in which an agent starts sessions autonomously according to a cron expression.